# Shift handover note: MCP tunnel rollout, stage one of three complete

**System:** Claude Enterprise MCP tunnel, installed with Helm in namespace `mcp-tunnel`.

**Where we are.** The chart is installed. Three stages follow an install: checking the tunnel client's connection, adding every MCP server as a custom connector in claude.ai, and verifying with a real tool call. I finished the first.

**What I ran**

```bash
kubectl -n mcp-tunnel get pods -l app.kubernetes.io/component=gateway
kubectl -n mcp-tunnel logs -l app.kubernetes.io/component=gateway -c tunnel-client --prefix --tail=-1 |
  grep -E "relay authenticated|at capacity"
```

**What I saw.** All three required conditions hold:

- `READY` is `2/2` on each gateway pod.
- Our route names are listed on the `relay authenticated` lines.
- The search returned no `at capacity` line.

**What remains unknown.** The domain or the certificate could still be wrong. The connection check can't confirm either, and the tool call is the only thing that does. Please don't announce the tunnel as working yet.

**For your shift.** After the connectors exist and a member has made a tool call, read the other container's log. The selector and `--prefix --tail=-1` are unchanged, but the container becomes `mcp-proxy` and a time window is added:

```bash
kubectl -n mcp-tunnel logs -l app.kubernetes.io/component=gateway \
  -c mcp-proxy --prefix --tail=-1 --since=2m | grep "request completed"
```

You have 2 minutes after the call to run it, so be at the terminal when the member sends the request.

**About clean-up.** Removing the tunnel comes after verification in the setup sequence, but it isn't a finishing step of the rollout. It is done only once the tunnel is no longer needed, and we need this one.